# Worked example: changing a Claude Code rule in the middle of a turn

Priya has Claude Code v2.1.234 working on a deployment script. She wants Claude to list storage buckets with `aws s3 ls`, but the call is blocked.

Without waiting for Claude to finish, she types `/permissions`. The dialog opens while Claude works and shows each permission rule with the `settings.json` file that supplies it. She finds a deny rule, `Bash(aws *)`.

Her first attempt is to add the allow rule `Bash(aws s3 ls)`. Claude Code applies added or removed rules starting with Claude's next tool call in the same turn, so the rule is live right away. Versions before v2.1.234 queued the command until the turn had finished. The call is still refused, though. Evaluation runs deny, then ask, then allow, and stops at the first match no matter which rule is narrower. An allow rule can't open an exception in a deny rule.

She then removes the deny rule and adds `Bash(aws *)` as an ask rule:

| Rules in place | Result for `aws s3 ls` |
| :- | :- |
| deny `Bash(aws *)`, allow `Bash(aws s3 ls)` | Blocked |
| ask `Bash(aws *)`, allow `Bash(aws s3 ls)` | Prompts for confirmation |
| allow `Bash(aws s3 ls)` only | Runs without manual approval |

Now the command prompts her, because ask outranks allow even when the allow rule is more specific. Priya keeps this arrangement, since she prefers to confirm each `aws` call.

Auto mode is available to her session, so the same dialog has an **Auto mode** tab where she can view the auto mode classifier rules.